A furniture maker's PHP developer is adding two tabs to an internal Slack admin tool. One tab should list only what was saved on a channel, and the other should list what ends up applying to it. Her first plan was a second data store for the computed values.

The Claude Tag API, a beta for Claude Enterprise organizations only, produces both views itself. Every `GET` request that returns channels or workspaces takes the `include_inherited` query parameter, which decides what `settings` holds in the JSON response:

| Tab | Parameter value | Contents of `settings` |
| --- | --- | --- |
| Saved | `false` (the default) | Stored values |
| Applying | `true` | Values after inheritance from broader levels |

In her PHP SDK code the parameter is spelled `includeInherited`, as it is in Java. C# and Go call it `IncludeInherited`.